**Will a new hire see more than before?**

Marguerite manages a small operations team, and a trainee has asked to look up company records through an AI assistant. The trainee's Ontra account shows only part of what Marguerite's does. Her question is simple: would asking through Claude turn up records that the trainee's login normally doesn't show?

According to Ontra's listing in the Claude marketplace, it would not. The Ontra MCP Server, which lets people query Ontra data from Claude and other AI tools, returns results that respect existing Ontra permissions. In the listing's words, "users only see data they already have access to." Access is therefore decided by what each person is already permitted in Ontra. By Ontra's account, the trainee asking about funds or agreements from Claude sees the data those permissions allow, and Marguerite sees what hers allow.